A teacher covering an unfamiliar earth science unit wants to know which wrong ideas students tend to bring and what to say when they surface. Anthropic's `k12-lesson-differentiation` skill requires two elements in its differentiated science lessons that speak to this.

Per-level misconception notes give the common science misconceptions at each level, a teacher conferring move, and a signal for small group. They appear as an inline callout within each tiered activity block and run at most 2 sentences per level.

The sensemaking conflict prompt explicitly surfaces the tension between a student's prior conception and what they observed. It is embedded in the Investigation or in the CER task, where students write their explanation. The skill's science reference gives this frame for naming such a conflict: "I thought ____ but I observed ____. Now I think ____."